The Claude Haiku 4.5 to Claude Haiku 5.5 upgrade was tested on Anthropic's Claude Managed Agents task set, with Claude Haiku 4.5 as served and Claude Haiku 5.5 at `medium` effort. Attempts passed rose from 62% to 93%. Token cost per attempt fell from $0.041 USD to about $0.010 USD, which works out with the higher pass rate to about 84% less per passed attempt. Each model was run only once.